A sensitivity label rule in Claude Enterprise Inference hooks runs on the organization's AI security server and looks at `file.sensitivity_labels.type` in every file frame, the message sent for an upload under the beta file checks. That field reports the outcome of reading Microsoft Purview labels as `found`, `unreadable`, `not_applicable`, or `not_checked`. The organization's own policy decides which verdict each answer gets, with one requirement: the rule must state how it handles `not_checked` and `unreadable`. Any value the rule doesn't recognize should be handled as `not_checked`.